# Security Briefing: Formula Injection in entity-compliance Output

**Subject.** The entity-compliance skill in the corporate-legal plugin of Anthropic's claude-for-legal repository tracks entity filings and can write them out for spreadsheets. It instructs Claude to neutralize formula injection before writing any cell in Excel, Sheets or CSV output.

**Threat.** Formula injection occurs when text placed in a cell is interpreted as a formula. The skill regards counterparty-sourced text as attacker-controlled and names contract quotes, party names, registered agent data and CLM exports as examples. A cell that begins with `=`, `+`, `-`, `@` or certain whitespace characters, such as a tab or line break, will be read as a formula or will break the row structure.

**Control.** The cell is prefixed with a single quote:

```
'=SUM(A1:A10)
```

The spreadsheet displays this as the text `=SUM(A1:A10)` and does not execute it. CSV output needs a second measure, RFC 4180 quoting, to escape embedded commas, double quotes and newlines.

**Scope.**

| Cell content | Treatment |
|---|---|
| Text from a document, a tool result or a user paste | The defense applies to every such cell |
| Column headers that Claude controls | Considered safe |
| Computed values that Claude produces | Considered safe |

**Status.** The skill calls the defense "not optional". Its reasoning is that a spreadsheet which triggers a macro or exfiltrates data via DDE when the user opens it in Excel amounts to a supply-chain attack on that user.